**A colleague told me to "run a sweep" before shipping our summarization endpoint on the Claude API. What does that mean, and when do I need one?**

Your colleague means an effort sweep. Effort is the Claude setting that controls how many tokens go into a response. In a sweep you hold one prompt fixed, send it once at every effort level, and compare the tokens used and the time taken for each call.

Two occasions call for it. One is adopting a Claude model, since each model is calibrated differently. The other is tuning a route in your application, which describes your summarization endpoint. Drop any level your model lacks from the sweep, because the available levels differ by model.